**Q: Stuck on `@anthropic-ai/sdk` 0.120 for now. Any trap in combining the tool runner with web search or code execution?**

There is one, and it is silent. On `@anthropic-ai/sdk` releases before 0.121.0, and on Python `anthropic` releases before 1.1.0, the tool runner (beta) does not resume a turn that stops with `pause_turn`, the stop reason returned when the server-side tool loop hits its iteration limit. The runner just ends and gives you the paused, unfinished turn as the final message. No error is raised, so your code can treat partial work as a complete answer.

While you remain on such a release, handle `pause_turn` in a manual loop: append the paused response unchanged as an assistant message, send the request again, and cap the resumes. From those versions onward the runner resumes by itself.